Late in drafting, a cleaning company owner suggests dropping in a plausible contract value and moving on. He also fears that notes left in the draft might reach the agency by accident. The grant-rfp-writer skill in Anthropic's Small Business plugin addresses both points. For a missing number, it calls for a gap marker, a note such as `[NEEDS RAY]` that says who can answer and what is needed. Its drafting reference holds that a gap the owner fills in five minutes beats an invented figure that survives into three future proposals because it was already written down and looked authoritative.

On the second worry, the rule is "Never let a placeholder ship." The skill's pre-submission check greps (searches the text) for every marker and blocks on any that remain, so the owner supplies the real value before submitting.